**Linking `ant apply` files together: paths, nested paths and pins**

Relative paths connect the files of an `ant apply` project (`ant` CLI 1.30.0 or later). A path may also sit inside an object, and neighboring keys such as `access` survive, as in this Claude API deployment frontmatter:

```yaml
agent: ../agents/reviewer.md
resources:
  - path: ../memory_stores/review-notes.yaml
    access: read_write
```

References to agents and skills are pinned to the version just applied, so a change to `reviewer.md` or a skill reaches everything that references it during the same run. For an agent your files don't manage, write its `agent_...` ID.